**Can I run Claude Managed Agents on my own Kubernetes cluster? I can't find a public download anywhere.**

Yes, but access is gated. You request access to self-hosted Claude Managed Agents through your Anthropic account team, and the same team handles access to the release archive download. If you belong to a Claude Console organization that already has access, sign in to the Claude Console and switch to that organization.

The release archive contains two Helm charts, `cma-server` and `cma-sandboxes`, which run the stack on a Kubernetes cluster. After downloading the archive, extract it and run all the install commands from its top directory. Paths such as `kubernetes/server/chart` and `kubernetes/server/Dockerfile` are relative to that directory.